Suppose an admin assigns a custom role to a group in order to control access to Claude Cowork or Claude Code, and one member is unaffected. The thing to check is that member's role, because a custom role takes effect only when the user's role is set to Custom. This group-based mechanism for deciding who reaches Claude Cowork, Claude Code, and other Claude product surfaces is RBAC (role-based access control).